`chat_history_legal_hold:read:admin` and `chat_history_legal_hold:write:admin` are Zoom classic OAuth scopes (app permissions, each with a list of associated APIs) for chat history legal holds. The read scope, "View Chat History Legal Hold Info", covers List legal hold matters, List legal hold files by given matter and Download legal hold files for given matter. The write scope, "Manage Chat History Legal Hold Info", has those three plus Add a legal hold matter, Update legal hold matter and Delete legal hold matters. Both are documented in `classic-scopes.md` in the Zoom plugin of anthropics/knowledge-work-plugins.